On Tuesday, a marketing analyst named Greta spent an hour walking Claude Cowork through a campaign's history. On Wednesday she opened a new session and found herself explaining the campaign again, although Claude still knew her role and formatting preferences.

Both sessions happened outside a project. Outside a project, each Cowork session starts fresh, with two exceptions. One is global instructions, the standing brief in Settings, which is why her role and preferences carried over. The other is what Claude remembers on its own, which applies in tasks that run remotely with memory on. For campaign knowledge that accumulates, Greta should create a project, a workspace tied to one stream of work, by clicking **Projects** in the sidebar and then **New project**. Inside it, every conversation adds to what Claude knows about the campaign.